**`aws bedrock list-inference-profiles` for region issues**

`aws bedrock list-inference-profiles` shows which models are available in a region, which makes it a useful check when Claude Code on Amazon Bedrock has region issues:

```bash
aws bedrock list-inference-profiles --region your-region
```

Two more steps go with it. Set the `AWS_REGION` environment variable to a supported region, such as `us-east-1`. Also consider using inference profiles when you need cross-region access.